**Q: I'm starting my first Zoom App and keep seeing different ways to log users in. How many are there, and which one goes where?**

The Zoom Apps SDK OAuth reference in the partner-built Zoom plugin, part of Anthropic's knowledge-work-plugins GitHub repository, describes three OAuth flows. The web-based redirect flow opens a browser and redirects back, and it is used for the initial install from the Marketplace. In-Client OAuth shows a popup inside Zoom with no redirect. It handles subsequent authorizations, and the reference labels it the best UX. Third-party OAuth goes through an external provider such as Auth0 or Google, and it fits apps that need authentication outside Zoom.